Compaction in Claude Desktop is the way sessions in the Claude tab and the Code tab keep a long conversation inside the model's context window. When a session compacts, it sends one request that asks the model to summarize the conversation up to that point. The session then carries on from that summary.